`telegram-editorial-link-digest` is an Agent Skill included in Telegram Posts Skills - Automations.app, a plugin available on the Claude marketplace. It creates four kinds of Telegram content: a channel digest, a weekly roundup, a resource bundle or a news post. The plugin's listing states that these posts come with accurate summaries, dates, clear sources and verified links.